**Limiting web identity tokens for Claude Desktop users on Claude Platform on AWS**

People using Claude Desktop on 3P with Claude Platform on AWS are allowed `sts:GetWebIdentityToken` only under conditions on the token audience and on the service last called through:

```json
{
  "Effect": "Allow",
  "Action": "sts:GetWebIdentityToken",
  "Resource": "*",
  "Condition": {
    "ForAnyValue:StringEquals": {
      "sts:IdentityTokenAudience": [
        "https://api.anthropic.com",
        "https://platform.claude.com"
      ]
    },
    "StringEquals": {
      "aws:CalledViaLast": "aws-external-anthropic.amazonaws.com"
    }
  }
}
```

Two more statements accompany this one. The first permits `aws-external-anthropic:CreateInference` and `aws-external-anthropic:CountTokens` on your own workspace ARN, shaped like `arn:aws:aws-external-anthropic:us-west-2:123456789012:workspace/wrkspc_01AbCdEf23GhIj`. The second permits `sts:TagGetWebIdentityToken` on `*`. Together, the three form the inline policy of the IAM Identity Center permission set used for AWS sign-in.